Reference the picture or include it: Claude vision offers both choices to a TypeScript program calling the Claude API. Referencing means sending only the address where the image can be found. Including means encoding the image and carrying the data in the request. The outer block is `type: "image"` either way, and the selector is the nested `source.type` field, set to `"url"` for a reference or `"base64"` for embedded data.

```typescript
source: { type: "url", url: "https://example.com/image.png" }
source: { type: "base64", media_type: "image/png", data: imageData } // imageData: base64 string
```